SEP-2567, "Sessionless MCP via Explicit State Handles" (created 2026-03-11, status Final), removes sessions from the Model Context Protocol (MCP) and offers server authors guidance on state handles. A state handle is an identifier, such as a `basket_id`, that a creation tool returns and later tool calls accept as an argument. None of that server guidance is normative. The proposal treats handles as a tool-design pattern rather than a protocol feature, so each server can shape its handles in whatever way suits its domain.